**Q: I'm creating a lot of Claude Managed Agents sessions on Amazon Bedrock, and IDs like `sesn_01...` mean nothing to my teammates. Can I give a session a friendly name?**

Yes, use `title`. It is an optional body parameter of the beta Create Session endpoint on Amazon Bedrock (`POST /anthropic/v1/sessions`), and it holds a human-readable session title as a string of up to 500 characters. The field also accepts null.

```json
"title": "Quarterly sales summary, first draft"
```

If you generate titles from longer text, such as a ticket description, trim them to 500 characters first. For key-value labels instead of one readable name, the same request takes `metadata`, with a maximum of 16 pairs, keys up to 64 characters and values up to 512 characters.